**How does an MCP server signal autocomplete support?**

It includes `completions` in its `ServerCapabilities`, the object that describes what a Model Context Protocol (MCP) server supports. Under the 2026-07-28 schema, the `completions` field is present if the server supports argument autocompletion suggestions. The minimum baseline form is:

```json
{
  "completions": {}
}
```

The field's type is `JSONObject`, and the empty object is enough because the presence of the key carries the signal. Like every known field of `ServerCapabilities`, `completions` is optional, so a server that offers no argument suggestions leaves it out.